**Q: RavenDB MCP server from the Claude marketplace: connection-string secrets get masked in its output, right?**

Yes. According to its Claude marketplace listing, the RavenDB MCP diagnostics server masks connection-string secrets in the JSON it returns. The server is a local, read-only diagnostics tool: you point it at a RavenDB cluster and an AI agent calls its tools to inspect things such as database, task and storage state. The results come back to the agent as JSON, and any connection-string secrets in that JSON appear masked. The stated masking applies specifically to connection-string secrets in the returned JSON.